**Q: Checking my understanding of the Zoom Video SDK on Windows: initialize, attach the listener, join, and then wait for a callback. Right order?**

That order is correct. The Session Join Pattern example in the Zoom plugin, part of Anthropic's knowledge-work-plugins repository, lays out four stages in sequence. First comes InitSDK, where the SDK object is created and initialized. Second, `addListener` registers the delegate, the object whose methods the SDK calls when events occur. Third, `joinSession` is called with a session context that carries a JWT as its token. Fourth, the SDK invokes the delegate's `onSessionJoin` callback. In the example, that callback prints "Session joined successfully!" and marks the program as being in a session.